Tuning latency, cost and accuracy for each use case was the benefit that one automotive executive saw in Claude's model family. "The flexibility of having Sonnet and Haiku models easily available via API in Amazon Bedrock lets us optimize for latency, cost, and accuracy based on each specific use case," he said in Anthropic's case study. He also said that Claude consistently ranks among the most advanced generative AI models available. The speaker was Ben Flusberg, Cox Automotive's Chief Data Officer.